A backend engineer named Tomasz has a working Claude Code plugin and assumes that letting teammates install it by name means filling out an application and waiting for approval. He would like to skip that step.

He can, by running his own marketplace. In Claude Code, an author's own marketplace is nothing more than a file, `.claude-plugin/marketplace.json`, that lists the plugin and is added to a git repository. The moment that file is in the repository, the plugin counts as published. No submission form is involved.

Tomasz also gets a choice of location. The `marketplace.json` file can sit in the plugin's own repository, or he can keep it in a separate repository. Either placement works, so he can pick whichever suits how his team organizes its code.